An administrator at a small accounting firm wants an on/off switch in her Go admin tool, so that she can put a deployment on hold during an office move and bring it back afterwards. She searches for a method called `Resume` and finds none.

The Anthropic Go SDK names this pair `Pause` and `Unpause`, both on the beta service `client.Beta.Deployments`. Each takes a context, the deployment ID and its own params struct:

```go
var pause anthropic.BetaDeploymentPauseParams
paused, err := client.Beta.Deployments.Pause(ctx, deploymentID, pause)

var unpause anthropic.BetaDeploymentUnpauseParams
resumed, err := client.Beta.Deployments.Unpause(ctx, deploymentID, unpause)
```

`Pause` sends POST /v1/deployments/{deployment_id}/pause, and `Unpause` sends POST /v1/deployments/{deployment_id}/unpause. Both return `*anthropic.BetaManagedAgentsDeployment`, so either side of her switch gets the deployment object back.